**If I ask for a deck and say nothing about the background, my understanding is that Anthropic's pptx skill steers Claude toward white and away from those creamy beige tones. Is that right?**

Yes. With no background specified, the pptx skill in the anthropics/skills repository tells Claude to use white (`FFFFFF`) or the user's brand palette. It warns against defaulting to cream or beige and lists four warm-neutral hex values to avoid as defaults: `F5F5DC`, `FAF0E6`, `FAEBD7` and `FFF8E1`.

A second default is ruled out as well. The skill says not to default to blue, and to pick colors that reflect the specific topic of the presentation.